**Are archiving a session and deleting a session the same permission on Claude Platform on AWS? What's the full list?**

They are separate IAM actions. `ArchiveSession` authorizes `POST /v1/sessions/{id}/archive`, while `DeleteSession` authorizes `DELETE /v1/sessions/{id}`, so you can grant one without the other.

Sessions have six actions in total, all under the `aws-external-anthropic` prefix. The other four are:

- `CreateSession`, for `POST /v1/sessions`.
- `ListSessions`, for `GET /v1/sessions`.
- `GetSession`, for reading a session's metadata, events, resources and threads.
- `UpdateSession`, for `POST /v1/sessions/{id}` and for writes to an existing session's events, resources or threads.